Mei, a freelancer finishing a recipe app, expected to see a live phone screen beside her chat in Claude Code Desktop. She typed "see if it's okay now," and nothing appeared.

What she was waiting for is the iOS Simulator pane, a public beta feature on macOS that opens automatically when Claude builds, installs, launches, or checks an app in a simulator. When it stays closed, two causes are worth considering:

- **Intent:** Claude may not have recognized that she wanted to run or test the app. Stating the goal explicitly addresses this.
- **Tooling:** the simulator tooling may be missing. It comes from Apple and isn't included in the desktop app, so Xcode and the iOS simulators have to be installed.

Organization policy, a HIPAA configuration in an Enterprise organization, a third-party provider, or a Claude Desktop version older than v1.24012.0 can also keep the pane away.